**Hosted PDF. Smallest `source` object for citations?**

Two keys, `type` and `url`. The Claude API accepts a web address as the source of a `document` block, so you neither base64-encode the PDF nor upload it to the Files API. In Python:

```python
{
    "type": "document",
    "source": {
        "type": "url",
        "url": "https://assets.anthropic.com/m/1cd9d098ac3e6467/original/Claude-3-Model-Card-October-Addendum.pdf",
    },
    "citations": {"enabled": True},
}
```

Swap in your own PDF's address. Keep `"citations": {"enabled": True}` on the block, since that setting turns on citations for the document. The API extracts the PDF's text and splits it into sentences, and citations refer to page numbers starting at 1. A scan that has no extractable text can't be cited, because Claude can't cite images.